`WebSearchTool20250305` is the web search class in the Claude API Java SDK for models older than Claude 4.6, for Vertex, and for Foundry deployments hosted on Azure. Outside those cases, the class to use is `WebSearchTool20260318` from `com.anthropic.models.messages`, a variant with dynamic filtering for Claude 4.6 and later models, Fable and Mythos included. Web search is a non-beta feature, so requests that include it are sent through `client.messages()`.